Used-bike listings arrive at a marketplace as free text, and Claude turns each into a fixed-format record of brand, frame size and price. After a network blip, the developer's recovery code sends the half-received record back with a request to "keep going."

That move is wrong for this kind of request. The usual way to recover a broken Claude Messages API stream is capture-and-resume: save the partial response, send a continuation request, and stream the remainder. Two features are excluded from it: structured outputs and strict tools. The marketplace's requests use structured outputs, so an interruption calls for a simpler handler:

1. Throw away everything received from the broken stream.
2. Send the original request again, with no instruction to continue.

A stream with strict tools gets the same treatment. The continuation code can stay in place for the site's plain-text streams, such as seller tips.